**Two levels of visibility into a background job**

An application that displays progress for a dynamic workflow in Claude Managed Agents can look at the run as a whole and at the individual agents in it. For the whole, it reads the session's event stream, since that's where run events show up. For a single agent, it lists the threads, picks one, and reads or streams that thread's separate events. That per-agent unit is the session thread. Managed Agents is in beta under the header `managed-agents-2026-04-01`, and Amazon Bedrock lacks the `multiagent_20261001` type that dynamic workflows use.